**Timeline: a law-student practice profile from setup to the first month**

This timeline follows the practice profile used by the law-student plugin in Anthropic's claude-for-legal GitHub repository. The profile is the config file in which the plugin's `cold-start-interview` skill records a student's classes, bar jurisdiction and learning style.

**Setup.** The student runs `/law-student:cold-start-interview` and answers its questions. By the skill's own claim, ten minutes of setup is enough to get a working profile.

**Right after the profile is written.** The skill directs Claude to close with a note headed "Your practice profile learns." It tells the student that the profile improves as they use the plugins, and it lists ways to make changes.

**During everyday use.** Adjustments can be requested in ordinary language at any point. The note's examples are "update my playbook to prefer X" and "change my escalation threshold to Y," and it says that the relevant skill will write the change.

**When one part needs revisiting.** Suppose a new semester brings a new class list, which the skill names among the things students most commonly tweak later. The student can be re-interviewed on just one part of the profile by running:

```
/law-student:cold-start-interview --redo <section>
```

Editing the config file directly is the other route, and the file is at `~/.claude/plugins/config/claude-for-legal/law-student/CLAUDE.md`.

**After a month.** The note's final claim contrasts this point with the ten-minute working profile: "A month of use gets you one that reads like you wrote it yourself."